**Q: Department groups work for most of our Claude Enterprise settings, but one risk boundary doesn't fit inside any department. Do we have to scrap them and regroup everyone by risk?**

No. Use the hybrid pattern, which is where companies that need a risk boundary typically end up. Keep department groups for the everyday controls, and carve out a dedicated group where the boundary sits, so each control lands on a group shaped for it. One condition matters: keep the carved-out members out of the broad group. In Claude Enterprise, a member of several groups gets the union of every group's role, and that union rule can't take a permission away.